Standard cost is not stored with the sensitive commercial rates in the Claude for Manufacturing plugin. It comes from the plant's ERP, where plenty of internal people already see it. The remaining items that the `onboarding` skill captures are treated as preferences rather than secrets: export paths, shift boundaries, vocabulary, the capability profile, templates, standards and clauses. These live in the readable config profile.